A cloud engineer whose company reaches Claude through its Amazon account copied a status-check command that points at `api.anthropic.com` with a bearer key. His shell, however, holds AWS credentials. On Claude Platform on AWS, the Retrieve a Message Batch call (beta API reference) goes to a regional AWS host and is signed with AWS SigV4, the scheme that curl's `--aws-sigv4` option applies:

```bash
curl https://aws-external-anthropic.$AWS_REGION.api.aws/v1/messages/batches/$MESSAGE_BATCH_ID \
    -H 'anthropic-version: 2026-10-21' \
    --aws-sigv4 "aws:amz:$AWS_REGION:aws-external-anthropic" \
    --user "$AWS_ACCESS_KEY_ID:$AWS_SECRET_ACCESS_KEY" \
    -H "x-amz-security-token: $AWS_SESSION_TOKEN" \
    -H "anthropic-workspace-id: $ANTHROPIC_AWS_WORKSPACE_ID"
```

The region appears in both the hostname and the signing string. His access key ID and secret go in `--user`, the session token in `x-amz-security-token`, and the workspace ID in the `anthropic-workspace-id` header.